# Choosing between `/goal` and `/loop` in Claude Code

Claude Code has two commands that keep Claude active beyond a single reply. They answer different needs, so the choice depends on whether the work has a finish line or a rhythm.

**Pick `/goal` when you can state what "done" means.** The syntax is `/goal [condition|clear]`. Once a goal is set, Claude continues across turns until the condition is met, or until the goal clears for another reason.

```
/goal every test in the payments folder passes
```

Typing `/goal` alone reports the current goal, or the one most recently met. To drop an active goal before it finishes, pass any one of six words: `clear`, `stop`, `off`, `reset`, `none`, or `cancel`.

**Pick `/loop` when the same prompt should run again and again.** It is a bundled skill, meaning a skill that ships with Claude Code, and its syntax is `/loop [interval] [prompt]`. The repetition lasts while the session stays open. `/proactive` is an alias.

```
/loop 5m check if the deploy finished
```

Both arguments of `/loop` are optional. Leaving out the interval lets Claude self-pace between iterations. Leaving out the prompt makes Claude run the built-in maintenance prompt or your `loop.md`.

| Need | Command |
|---|---|
| Work until a condition holds | `/goal <condition>` |
| See the present or last met goal | `/goal` |
| Abandon a goal early | `/goal clear` |
| Repeat a check on an interval | `/loop <interval> <prompt>` |
| Repeat with timing left to Claude | `/loop <prompt>` |
| Repeat maintenance or `loop.md` | `/loop` without a prompt |